Supplier bills reach Rosa's café by email and on paper that she scans. She categorizes them late at night, then checks her balance and hopes it covers everything.

In the Small Business plugin for Claude, the `/pay-the-bills` skill covers the whole routine. It codes the bills, checks that she has the cash, and lines up the payment run for her OK. To do so it runs three other skills: `ap-processor`, `cash-flow-snapshot` and `month-end-prep`.

When Rosa wants only the sorting, she can run `ap-processor` alone. That skill pulls bills from her inbox or uploads, codes each to the right account, and lines up who to pay. The tools `ap-processor` uses are Expensify, Gmail, Intuit QuickBooks, NetSuite, Notion, Ramp, Xero and Zoho Books.